**Deployment note: configuring a PHP worker for Claude on Google Cloud**

*Context.* A queue worker built on the Anthropic PHP SDK is being packaged as a container image. It will call Claude Models on Google Cloud, and the image contents depend on which offering the team has.

*Client.* Google Cloud has a Google managed offering and an Anthropic managed one. The first is served by `Anthropic\Vertex\Client`, created through `::fromEnvironment()`. This team has the Anthropic managed offering, so the worker uses `Anthropic\GoogleCloud\Client`, a beta class that is created with `new`.

*Image build.* The beta client requires `google/auth` as a soft dependency, meaning an additional package beyond the SDK itself. The build step installs it explicitly:

```bash
composer require "anthropic-ai/sdk" "guzzlehttp/guzzle:^7" "google/auth"
```

*Workspace ID.* There are two ways to tell the client which workspace to use. One is the constructor argument:

```php
// $workspaceId comes from the worker's own configuration
$client = new Anthropic\GoogleCloud\Client(workspaceId: $workspaceId);
```

The other is the environment variable `ANTHROPIC_GOOGLE_CLOUD_WORKSPACE_ID`. The team prefers the variable, because staging and production can then run one image with different values.

*If an AWS deployment follows.* The SDK's other beta platform client, `Anthropic\Aws\Client` for Claude Platform on AWS, has the same structure with different names:

| Setting | Google Cloud (Anthropic managed) | Claude Platform on AWS |
|---|---|---|
| Soft dependency | `google/auth` | `aws/aws-sdk-php` |
| Constructor argument | `workspaceId:` | `workspaceId:` |
| Environment variable | `ANTHROPIC_GOOGLE_CLOUD_WORKSPACE_ID` | `ANTHROPIC_AWS_WORKSPACE_ID` |

Each client has its own variable name, so an AWS deployment would define `ANTHROPIC_AWS_WORKSPACE_ID` in its manifest.